Which step checks Claude's reply against your Zod schema, and which one prepares the schema? In the Claude TypeScript SDK these are separate jobs within structured outputs (JSON replies that follow a schema). Validation of the reply is done by `client.messages.parse()`, which places the result in `parsed_output` with a type matching the schema, so a manual decoding step is unnecessary.

```typescript
import { zodOutputFormat } from "@anthropic-ai/sdk/helpers/zod";

const format = zodOutputFormat(OrderSchema); // OrderSchema is a z.object(...)
// in the parse() call: output_config: { format }
```

Transforming the schema for `output_config.format` is the job of `zodOutputFormat()`.